Nadia tests a Windows meeting app on virtual machines as well as on ordinary desktops, and she asks the developer whether the method of drawing video can be chosen instead of left to the default.

The Zoom Meeting SDK for Windows supports several rendering backends, configured through `InitParam.renderOpts.videoRenderMode`. The Zoom plugin's Custom UI architecture page lists the values:

```cpp
enum ZoomSDKVideoRenderMode {
    ZoomSDKVideoRenderMode_None = 0,       // Auto (default)
    ZoomSDKVideoRenderMode_Auto,
    ZoomSDKVideoRenderMode_D3D11EnableFLIP, // D3D11 with DXGI flip model (best)
    ZoomSDKVideoRenderMode_D3D11,           // D3D11 standard
    ZoomSDKVideoRenderMode_D3D9,            // D3D9 fallback
    ZoomSDKVideoRenderMode_GDI,             // GDI software fallback (VMs)
};
```

`ZoomSDKVideoRenderMode_None`, with value 0, means auto and is the default, and `ZoomSDKVideoRenderMode_Auto` also exists. The page calls `ZoomSDKVideoRenderMode_D3D11EnableFLIP` the best option, with standard D3D11 next to it and D3D9 as a fallback. For Nadia's virtual machines, the relevant value is `ZoomSDKVideoRenderMode_GDI`, the software fallback intended for VMs.